A developer is building an internal dashboard for a newsroom that should show every agent the editorial team has created. She already lists them from her terminal, and now she wants to know which HTTP method, path and host sit behind that command, so she can make the same call from the dashboard's backend.

The `ant` CLI for the Claude API reveals this with its `--debug` flag, which prints the exact request to stderr:

```bash
ant --debug beta:agents list
```

The output opens with these lines:

```text
GET /v1/agents HTTP/1.1
Host: api.anthropic.com
```

Listing agents is a `GET` on the path `/v1/agents`, addressed to the host `api.anthropic.com`. Agents are a beta resource, and the same trace shows the other headers the CLI sends, including `Anthropic-Beta: managed-agents-2026-04-01`. The HTTP response follows in the same output.